The Virtual Claude Code Workshop from Anthropic and Tenex is hands-on from its first minute. Attendees take a ticket to a pull request (PR) in 90 minutes: they clone the repository, trace the code, build the feature and open the PR. Engineers from both Anthropic and Tenex are on the call to unblock participants who get stuck.